`CLAUDE.md` in the anthropic-sdk-python repository describes how to space a function body. Statements that do one step stay together, and a single blank line separates the steps: the guard clauses, the setup, the call, the handling of its result. A `return` stays with the statements that compute its value. A short body that does one thing stays packed, and a comment is not used as a separator where a blank line will do.

```python
def retry_delay(self, attempt: int, *, response: httpx2.Response | None = None) -> float:
    if response is not None and (retry_after := parse_retry_after(response)) is not None:
        return min(retry_after, MAX_RETRY_DELAY)

    delay = min(INITIAL_RETRY_DELAY * 2**attempt, MAX_RETRY_DELAY)
    jitter = 1 - 0.25 * random()
    return delay * jitter
```